File checks for Inference hooks apply to files uploaded in two places in claude.ai: chats and classic projects. For those uploads, an organization's endpoint can allow or deny the file before Claude stores it. Anthropic described this coverage on December 4, 2026, when it announced file checks as a beta feature on Claude Enterprise.